Kenji is a hobbyist building a small site that lists local concerts. While coding with Claude Code, he keeps visiting venue pages and copying their contents by hand, because he wants Claude to work with what those pages say.

What he is doing manually is web scraping, and firecrawl-mcp-server adds web scraping capabilities to Claude. It is an MCP server, meaning a program that extends Claude Code through the Model Context Protocol. Claude Code ships with the MCP client, so Kenji's part is registration. With no Claude Code session running, he enters `claude mcp add`, then a name he picks for the server, then the command that starts it. Restarting Claude Code triggers the connection automatically, after which Claude can use the scraping tools that the server provides.